A teammate on a voice-dictation product forwards a screenshot: the card they expected in the Claude Console isn't there, though they have refreshed all morning. The organization uses Claude Platform on AWS, and its private offer was accepted a few hours ago.

The missing item is the **HIPAA compliance** card, where HIPAA readiness is enabled. HIPAA readiness is available on Claude Platform on AWS under three conditions:

- The organization has an active private offer for Claude Platform on AWS. After acceptance, the card can take a day or more to appear.
- The organization has no Zero Data Retention (ZDR) arrangement. One that does must set up a separate organization in another AWS account, also with an active private offer.
- The person signs in with the Admin role.

If the card still doesn't appear, the team should contact its Anthropic account representative or sales team. Once enabled, the configuration is permanent.